**Checking the final text of an MCP prompt**

Two questions come up after writing a Model Context Protocol (MCP) prompt. Did the parameter values, such as a document ID, get interpolated into the text correctly? Is every necessary instruction present? Both can be answered by reading the messages the prompt generates, which are the ones that would be sent to Claude. Those messages appear in the Prompts tab of the MCP Inspector once the prompt is selected and its required parameters are provided.